**Finding the unpause control after risk detection steps in**

An agent that was paused by risk detection, rather than by a person, needs an administrator to bring it back; other users of the self-hosted Claude Managed Agents server can't lift an automatic pause. The administrator should also expect that a following check may pause the agent once more. In the server's console, the action isn't labeled "unpause". Look for **Resume**.